**Reviewing a PR that adds a beta batch: what Java mistake should I look for first?** *The diff calls `client.beta().messages().batches()` in the Claude Java SDK, and the class names look the same as before.*

Check the import block. The names look unchanged because `BatchCreateParams` and `BatchResultsParams` keep their names in the beta package, so only the package tells you which class the file uses. The rule is to import the one that matches the client path. For code on the beta Message Batches client, the lines should read:

```java
import com.anthropic.models.beta.messages.batches.BatchCreateParams;
import com.anthropic.models.beta.messages.batches.BatchResultsParams;
```

An import of `com.anthropic.models.messages.batches.BatchCreateParams` has no `beta` segment and pairs with `client.messages().batches()`. If that line appears next to a `client.beta()` batch call, ask the author to fix it.